**Redacted blocks arrive complete, so I can reject any delta that targets one?**

*I build content blocks from Claude API events without the SDK helper and treat unexpected deltas as protocol errors.*

That check is too strict if you send the `thinking-token-count-2026-05-13` beta header. A `redacted_thinking` block, which holds encrypted data for reasoning that was redacted for safety, does arrive whole in `content_block_start`. An estimated token count can follow it, though, in the form of a `thinking_delta` event with an `estimated_tokens` field.

Redacted blocks have no text field, so code that appends delta text to the current block has nowhere to put it. Accept the event, add any non-null estimate to your progress total, and leave the block as it arrived. It has to go back to the API unchanged, like any thinking block.